**Sorting instructions: top-level `system` or a message in the history?**

*Rule of thumb for which instruction goes where in a Claude Messages API request?*

Ask when the instruction starts to matter. One that covers the entire conversation stays in the top-level `system` field, for example "You are a code review assistant. Be concise." One that only becomes relevant later goes in a mid-conversation system message, meaning a `role: "system"` entry appended to `messages`. A typical case is "From now on, every suggestion must include explicit type annotations." The appended form also suits any rule you want to add without invalidating the prompt cache, because editing `system` alters the start of the cached prefix while appending leaves earlier turns intact. A single request can use both. On a model without mid-conversation system message support, use the top-level field or migrate to a supported model.